**Glossary: vendor product names in Claude Compliance API integrations**

The Claude Compliance API, available to Claude Enterprise plans and Claude Platform customers, lets security and compliance vendors monitor Claude activity inside their own tools. Vendors often integrate under a product or feature name, and the entries below link several names to their owners and purposes.

**Surface Command.** Rapid7's product with a unified asset and identity inventory. Through the Compliance API it takes in Claude Enterprise organizations, users, roles, groups, and settings. Each Claude account is correlated with identity provider, endpoint, and cloud data, which shows security teams who has access to Claude and where privileged access creates risk.

**Rubrik Agent Cloud.** The Rubrik product that helps organizations control how Claude is used at work. Teams can see who uses Claude, review activity when needed, and flag risky behavior.

**Rubrik SAGE.** The tool that teams use in Rubrik's integration to write policies in natural language. Those policies route alerts to the team's security tools.

**Smarsh Capture.** A Smarsh product that connects directly to the Compliance API in order to monitor and retain Claude Enterprise interactions. It supplies structured access to conversations and consistent, complete records, and it supports audit and regulatory response.

**Runtime authorization (Reva.ai).** Evaluating policy at the moment an agent acts. Reva.ai applies it to Claude Code and Claude Enterprise agents by way of pre-tool hooks and Inference Hooks. Every request is also checked against the agent's purpose and its normal patterns, so Reva can catch drift and misuse that would slip past permission checks alone.